**Do I need a higher-tier SuperBooks plan to use it with Claude, and am I going to see ads or upsells in the chat?**

No particular tier is needed: the SuperBooks listing in the Claude marketplace says the connector works on every SuperBooks plan. On the second point, SuperBooks states that no ads are served and no purchases are made in-chat. The listing adds that the connector generates no images, video or audio. What the connector does offer is bookkeeping work in your own SuperBooks account, such as inspecting transactions, finding unpaid invoices and pulling financial reports.